# How to Put a SEP in the MCP Review Queue for Formal Review

A SEP is a proposal for the Model Context Protocol (MCP) specification. These steps cover getting one queued for formal review by the Core Maintainers.

1. **Read the roadmap.** During release planning, Core Maintainers publish their priorities for the coming six to twelve months, together with dependencies across working groups and SDKs. Proposals that align with this roadmap receive review priority.

2. **Confirm where the pull request lives.** The queue entry for a formal review links to the SEP pull request in the specification repository at https://github.com/modelcontextprotocol/modelcontextprotocol. Authors of Extensions Track SEPs use this same repository, because those SEPs are not proposed in an extension repository.

3. **Have the right person submit it.** Submission to the queue at https://voting.modelcontextprotocol.io/p/seps is done by a working group lead or a Core Maintainer. The queue is open year-round, so there is no submission season to wait for.

4. **Check the entry.** Release managers maintain the queue, and every entry records these details:
   - a link to the proposal
   - the sponsoring group and its representative
   - the sponsor, if one has been assigned
   - the type of request, either formal review or pre-review (an early feedback discussion)
   - the readiness date, roadmap alignment and target review cycle

Two limits apply once the entry exists. Submitting a proposal secures neither review time nor a spot in a release. Appearing on the roadmap improves review priority, but it does not guarantee acceptance or inclusion in any particular MCP release.